A staff engineer named Tomasz turned down a suggested disk-usage alarm in the spring. He does not want to argue against the same suggestion after every later incident, and he wants to know where his decision will be remembered.

The `oncall-setup` skill in Anthropic's oncall-kit repository gives these decisions a fixed home. During Phase 1 (Mine), the skill has Claude grade the team's alerting against past incidents and write the resulting alert-coverage report to `alert-coverage.md` at the root of the repository. That file is permanent rather than a one-time setup output. Later post-incident proposals, and the decisions made about them, are appended to the same file. The stated reason is that declined proposals aren't re-proposed, so a rejection like Tomasz's stays on record beside the proposal it answered.